A podcast network's build system created the show-notes plugin and is scheduled to retire it. Unknown to the script, a producer added two improved versions later, and a delete would destroy those as well.

Deleting through the Claude Enterprise Plugins API permanently removes every version, whoever added it. Knowing who created the plugin is therefore not enough. Read every page of `GET /v1/organizations/plugins/{plugin_id}/versions` (scope `read:plugins`) and inspect each version's `created_by`. The Python SDK fetches further pages automatically:

```python
client = anthropic.Anthropic()
pipeline_keys = {"apikey_01Nq9vN6rT2zH7uW4bX5mR8s"}

versions = client.organization.plugins.versions.list(
    "plugin_01Hq3vX8kZcN2mB7pR4tY9wL", limit=50
)

all_ours = all(
    v.created_by is not None
    and v.created_by.type == "api_actor"
    and v.created_by.api_key_id in pipeline_keys
    for v in versions
)
```

A version passes only as an `api_actor` with one of the pipeline's `api_key_id` values. If a single version fails, `null` included, skip the automatic delete.